# Reading a script: the step that Python cannot do

Below is a short setup script for a self-hosted sandbox in Claude Managed Agents (beta), written with the Python SDK for the Claude API. It pauses halfway, and the pause is deliberate.

```python
import anthropic

client = anthropic.Anthropic()

environment = client.beta.environments.create(
    name="self-hosted", config={"type": "self_hosted"}
)
print(environment.id)

input("Generate the key in the Console, start the worker, then press Enter")

stats = client.beta.environments.work.stats(environment.id)
print(f"workers_polling={stats.workers_polling}")
```

**Where it runs.** The script belongs on your own machine, with `ANTHROPIC_API_KEY` set to a Claude API key. That key creates sessions and reads queue stats. It should never reach the host that runs the environment worker (the process serving the environment's queue), because the agent's tool calls execute there and could read it.

**The first call.** `config={"type": "self_hosted"}` is what makes the environment self-hosted. The Claude Console offers the same result at `platform.claude.com/environments` through **Create environment**, with **Self-hosted** selected under **Hosting**.

**The pause.** The worker authenticates to its queue with a different credential, the environment key, which begins `sk-ant-oat01-` and is exported on the worker host as `ANTHROPIC_ENVIRONMENT_KEY`. Generating it is possible only in the Console: open the environment and click **Generate environment key**. Creating the environment through the API does not change this.

**The last call.** The work stats include `workers_polling`, which should read at least 1 once a worker is connected. This call uses the Claude API key and not the environment key. Anyone porting the script should note the field's spelling: `workersPolling` in Java and PHP, `WorkersPolling` in C# and Go.